**We script everything through the Admin API. Are the Idira SWA issuer values different from what the Claude Console wizard takes?**

They're the same either way. A federation issuer for Idira Secure Workload Access (SWA) has a name, the trust domain's issuer URL, and `discovery` mode for its keys:

```json
{
  "name": "swa-prod",
  "issuer_url": "https://acme.secretsmgr.cyberark.cloud/api/swa/trust-domains/prod.example.com",
  "jwks": { "type": "discovery" }
}
```

Put your own tenant subdomain and trust domain name in `issuer_url`. That value is the trust domain's `oidc_discovery_url` without the trailing `/.well-known/openid-configuration`. Workload Identity Federation also needs a federation rule and a service account alongside the issuer.